**`console.error()` for logging in TypeScript MCP servers**

`console.error()` writes to standard error (stderr), which makes it a safe way to log from a STDIO-based Model Context Protocol (MCP) server written in TypeScript. It works for ordinary status messages as well as for failures:

```javascript
// ✅ Good (STDIO)
console.error("Server started"); // stderr is safe
```

A logging library is an acceptable alternative, provided that it writes to stderr or to files. What a STDIO server has to avoid is stdout, because output there corrupts the JSON-RPC messages.